**Q: If I tell Claude up front that nothing is connected, the portfolio-rebalance-review skill won't bother looking for an analytics platform, correct?**

That's mistaken. The skill, in Anthropic's Claude for Financial Advisors plugin, says an advisor's statement that nothing is connected does not count as the connection check for Step 2b (Portfolio Analytics), so Claude is told to run the check anyway. It looks for the analytics platform's tools, BlackRock Advisor Center being the example given, by the platform's own name and never by a guessed `mcp__*` prefix. When the tools turn up, the analytics run as part of the review and are not merely offered. The one thing the step waits on is your agreement to a save, and only when a new saved portfolio is needed.